**Email to a customer: your questions about our product-description tool**

Hello Priya,

You asked two things after the demo: whether your company can pay for the Claude usage directly, and whether the generated text is marked as AI-generated.

On payment, the relevant feature is Linked billing, which Anthropic released in beta on November 17, 2026. It lets a customer pay for the Claude usage in an app like ours through their own Claude organization. Please confirm one thing with your finance team: at launch it worked for customers whose organization pays Anthropic directly for API usage. If that describes you, you would link your organization to our app. From then on you could set a spend cap for our app in the Claude Console, or unlink us there.

Linking is followed by work on our side. We send the beta header `user-profiles-billing-2026-10-01`, and the payer is chosen request by request. Each call we make to `/v1/messages` sets the `billing_policy` field, which also applies to `/v1/chat/completions` requests.

On marking, our tool uses Claude Haiku 4.5. Anthropic reported on November 16, 2026 that text from Claude Haiku 4.5, Claude Sonnet 4.5, Claude Opus 4.5, and Claude Opus 4.6 carried its text watermark on supported platforms. Our "more varied wording" option sets `temperature` to a non-default value, and text from such requests might not carry the watermark. The same caveat covered non-default `top_p` and `top_k`. Our standard mode leaves all three parameters at their defaults.

Regards,
Daniel